**Q: Our team structures legal reviews in its own way. I assumed a plugin's skill is fixed and I'd have to live with the default /brief format. True?**

No, Claude can rewrite it for you. With the Legal plugin added in Claude Cowork and your sources connected, ask Claude to tailor `/brief` to where your decisions live, how your reviews are structured, and the format you read fastest:

```
Customize the /brief skill from the Legal plugin for my team. Our reviews and past decisions live in [where our reviews are stored] — set up the daily memo and the topic brief around how my reviews are structured and the format I read fastest.
```

Claude walks you through your document store and templates, rewrites the skill to match, and shows the result as a file card. Select **Save plugin** to add it to your account.